Keeping one terminal dedicated to a self-hosted Claude Managed Agents server separates its settings from other tools. Use that terminal for SDK scripts and `ant` commands that should reach the server, and start Claude Code or `docker compose` somewhere else. The reason is overlap in configuration: both of those tools read the same two variables that hold the server's address and key, `ANTHROPIC_BASE_URL` and `ANTHROPIC_API_KEY`.